**Rakuten thinks of AI agents as future coworkers, right?**

No. Yusuke Kaji, General Manager of AI for Business at Rakuten, rejected that framing when Anthropic asked him, in a Q&A about Claude Managed Agents, what end state the company is building toward. His words were: "We do not see AI agents as future colleagues or competitors. They are systems around us." He set aside two pictures at once, the agent as teammate and the agent as rival. Rakuten does build agents that work alongside employees in every business function, and its users assign them tasks through a Kanban-style system, yet Kaji's term for what agents are is "systems around us."